Clamping limits each coordinate from a Claude API response to the bounds of the resized image, from 0 up to its width or height. Do it ahead of the rescale to the original image, using the resized dimensions as the ceiling. A point that Claude places slightly outside the image is then pulled to the nearest edge and cannot map to a spot beyond your original. This Python example uses a 1075x1520 upload that a standard-tier model processed at 924x1307:

```python
resized_w, resized_h = 924, 1307
x, y = 926, 400  # slightly past the right edge

x = min(max(x, 0), resized_w)
y = min(max(y, 0), resized_h)
original_point = (x / resized_w * 1075, y / resized_h * 1520)
```